**As an Organization Admin I control most settings. Surely I can pause Compliance API recording during our EFS pilot?**

You can't. In a Claude Console organization that has Enterprise Frontier Safeguards (EFS), including one on Claude Platform on AWS, the Compliance API can't be switched off by the customer, and the Admin role doesn't change that. It comes on when the EFS terms are accepted and begins recording activity, whether or not any workspace has EFS turned on yet, because getting access doesn't enable EFS on a workspace. EFS is in beta. Treat the recording as part of the decision to accept, and note that removing your organization's EFS access also isn't self-service: that goes through your Anthropic account team.